**Making a request to Claude clear**

When the goal is to get across to Claude precisely what is wanted and what kind of response should come back, the work happens in the writing of the prompt. Best practices exist for drafting a prompt and for improving it afterward, and together they are called prompt engineering. A developer reaches for this toolkit when writing or revising a prompt, as opposed to scoring one.